**How can callers prove who they are to your own Managed Agents server?**

A newly installed self-hosted Claude Managed Agents server has everyone present the same secret, called the server API key. To have people and services authenticate with tokens from your company's identity provider as well, you configure single sign-on, which works with OpenID Connect (OIDC) providers. From then on, either credential gets a caller in. Teams that don't yet have the self-hosted offering should ask their Anthropic account team for access.